A budget analyst at a state transportation agency was asked in January how much the agency's staff had been using its AI assistant and roughly what that use had cost. The agency runs Claude for Government, and she wanted to know whether the product itself could report those numbers.

It can, in beta. Anthropic's Claude changelog entry of Dec 17, 2026 announced that usage and estimated spend views had become available in Claude for Government. The people who can see them are Organization Owners, so the analyst's route is through whoever holds that role at her agency. The Owner can look at usage and estimated spend directly, or pull the same figures through the Analytics API. Both the views and the API were labelled beta, and the spend figure is an estimate.